To decide whether an inherited instruction should stay, compare Claude Fable 5's results with it against the model's default behavior without it. A code review agent, for example, may carry a rigid twelve-step procedure written for a previous model. Should the reviews come out better once the procedure is gone, consider dropping it. This kind of review and trimming is the recommended scaffolding change for Claude Fable 5 known as refactoring existing prompts and skills.